**I'm filling in `trusted_proxies` for Claude apps gateway on Google Cloud. What goes in there? Does it matter what sits in front of it?**

It does matter. In `gateway.yaml`, `listen.trusted_proxies` lists the addresses from which the gateway accepts `X-Forwarded-For` when finding a developer's IP. The Google Cloud worked example, which is not a supported production deployment, uses these values for each front end:

- **Cloud Run reached directly, with no load balancer:** `169.254.0.0/16`.
- **Internal Application Load Balancer in front of Cloud Run:** `169.254.0.0/16`, your proxy-only subnet's CIDR, and the load balancer's IP address.
- **GKE internal Ingress of class `gce-internal`:** your proxy-only subnet's CIDR and the Ingress's IP address.

Notice that the GKE list leaves out `169.254.0.0/16`, while both Cloud Run lists include it.